Getting Claude to invoke a skill at the right moments is called triggering accuracy, and it depends mainly on one piece of text. Anthropic's skill-creator skill, published in the claude-plugins-official repository on GitHub, identifies that text as the `description` field in the frontmatter (opening metadata) of the skill's SKILL.md file. For this reason, once a new skill has been written or an existing one improved, Claude is told to offer the user a further stage that skill-creator calls Description Optimization.